A brand manager at a toy company, Daniel, wants to know whether his ads could appear in places that do not fit the brand. His agency runs the campaigns in Google Display & Video 360 (DV360), and he has promised that his review will leave their targeting as it is.

The skill that fits is `dv360-brand-suitability`, part of the Claude marketplace plugin Display & Video 360 Skills - Automations.app, which offers 12 AI agent skills for DV360. The plugin's listing describes it as auditing DV360 brand suitability, inventory restrictions, exclusions and measurement coverage "without changing targeting." That condition matters for Daniel: the skill audits those four areas, and the targeting that the agency set stays unchanged.

To use the skill, he adds the plugin by selecting "Add to Claude" on its marketplace listing.